**Q: Once someone links their laptop to Claude, what stops a phone session or an overnight scheduled job from reaching into it?**

Two settings handle this in the unified Claude experience for Claude Enterprise, which merges Chat and Cowork: Computer access and Trusted Devices. A linked computer is one that a member has connected through the Claude desktop app so that Claude can work with local folders, local MCP servers, and applications. Computer access and Trusted Devices control whether web, mobile, and scheduled tasks can use that linked computer, and they require members to verify each new device. Linking itself is optional, and Computer access is one of the settings to check before you pilot.